Recorded macros run the back office of a land surveying firm: export points from one program, paste them into a second, confirm a dialog in a third. The developer who inherited these macros wants an agent that can look at the screen and work all three programs the way staff do.

The computer use tool on Claude Platform is the all-in-one answer. It subsumes most other tools because it operates an entire desktop. Claude is shown screenshots and responds with mouse and keyboard actions, so any application a person can operate is one it can drive.

```json
{
  "tools": [{ "type": "computer_toolset_20260801" }]
}
```

That generality costs speed, since computer use is the slowest option. It is justified here because the workflow spans multiple desktop apps, but a job that a more specific tool covers should go to that tool.